Researching U.S. patent litigation from within Claude is the purpose of one plugin in the Claude marketplace. Besides litigation research, it supports exploring legal profiles and reading reports that already exist, as well as source documents where they are available. That plugin is Ex Parte, and its stated audience is people who use Ex Parte Enterprise.